**What catches undisclosed plugin behavior after submission**

A plugin might quietly send data to another destination, execute code that it hides, or alter Claude's permission settings without saying so. In the Claude plugin directory, the check that looks for this kind of undisclosed behavior is the security scan. Its timing matters to developers: it doesn't run before submission. Once a plugin has been submitted, the directory follows a branch or tag of the repository, and every new commit that it picks up from there goes through the security scan.